Every prompt in a terminal session has been refused since a firmware developer at a drone maker asked Claude Code about a config file containing a string her company's filter rejects. She would like to keep the useful work from earlier in the session.

Her Claude Enterprise organization uses Inference hooks, which send each governed request, with the whole conversation, to an AI security server for an allow or deny verdict. The rejected string is resent each turn until she removes it.

The way back in Claude Code:

1. Run `/rewind`.
2. Select the prompt that first brought the content in.
3. If asked, select **Restore conversation**.
4. Edit or clear the prompt that returns to the input field.

If she doesn't need the history, `/clear` starts over.